`google-business-profile` is the skill in the Windsor.ai for Organic Traffic plugin for Claude that works with Google Business Profile through Windsor.ai. According to the plugin's marketplace listing, it covers location views, clicks, calls, direction requests and search keywords. Its scope also takes in reviews and ratings, local posts and photos, and confirmed changes.